**Gumroad's customer support team before and after Claude**

Gumroad, an e-commerce platform for digital creators, has a flat structure in which support staff also contribute to product development. Anthropic's case study on the company says this created a need for tools that let non-technical staff do technical work. Gumroad chose Claude 3.5 Sonnet for coding tasks, and the support role changed.

| | Before Claude | With Claude |
|---|---|---|
| Main activity, per support team member Vatsal Kaushik | Primarily answering creators' questions after they reached out | Resolving queries faster, shipping features, and fixing bugs |
| Finding code to change | Support staff lacked engineers' contextual knowledge of an evolved codebase | Kaushik found Claude "quite accurate" at locating the files and sections needing edits, which saved time |
| Engineers and tickets | Engineers switched context to answer support tickets | The case study reports a significant reduction in that context switching |

Kaushik summed up the shift by saying Claude had "effectively promoted us customer supporters at Gumroad."

The case study lists feature work that the support team led: keyboard shortcuts for replying to tickets, sorting based on creator earnings, removal of assigned tickets from the "all" queue, support ticket analytics, holistic updates to help documentation, and improved purchase lookup.

Across the company, the case study reports a 300% increase in new features shipped to production and 4x faster feature deployment.